**Q: I'm nervous about flipping the organization-level toggle for Inference hooks. Will traffic start hitting our security server the moment I do? Also, where is it?**

In claude.ai, go to **Organization settings**, open **Data and privacy**, and find the **Inference hooks** section. The toggle is **Allow for your organization**. It is available to Claude Enterprise organizations and needs an Owner or Primary owner.

Turning it on sends nothing to your AI security server. It unlocks the Inference hooks settings page and, every time, forces **Enforce verdicts** off. That also applies to an older configuration that had enforcement on: it stays uninspected until someone turns **Enforce verdicts** on again. Inspection begins only with that second, separate step.